Change notices from Claude Managed Agents arrive at a regional library network's backend, which sorts them into one queue per kind of resource. The developer matched on the first letters of each name, and notices about credentials keep landing in the vault queue.

The supported webhook `data.type` values use eight resource prefixes: `session`, `vault`, `vault_credential`, `agent`, `deployment`, `deployment_run`, `environment` and `memory_store`. Two pairs begin alike, so compare the whole prefix before the dot. In Python, with `event` returned by the SDK's `client.beta.webhooks.unwrap()`:

```python
prefix = event.data.type.split(".")[0]  # "vault_credential", not "vault"
```

When planning which queues handle edits, note that the supported `.updated` types are `session.updated`, `agent.updated`, `deployment.updated` and `environment.updated`. There is deliberately no `memory_store.updated`. An endpoint receives only the types it is subscribed to, and subscriptions are set in Console under Manage -> Webhooks.